The default workspace's encryption key can affect delivery of Claude Platform organization webhooks (beta). If that customer-managed key encrypts a webhook endpoint's name, description, or signing secret and the key fails, you might miss every event until it works again. The gap includes the `external_key.failed` event about that same key, so the webhook might not report the failure that silenced it.